An MCP connection in @Claude's configuration attaches an MCP server to sessions, according to the `config-guide` skill of the claude-tag-troubleshoot plugin. It is one of the kinds of connection, meaning an authenticated link to an external service, and it is added to an identity profile that the admin selects. Once the server is attached, its tools become available in any session where that identity profile applies.